**Q: I run my own agent loop against the Claude API in TypeScript: call the model, execute tools, call again. Which SDK pieces let me add streaming without giving up that loop?**

Two of them: `stream()` and `finalMessage()`. Combining those with a tool-use loop is the pattern known as the streaming manual loop in the Anthropic TypeScript SDK.

In each iteration, start the turn with `client.messages.stream(...)` and show text as it arrives, for example through `stream.on("text", ...)`. Then `await stream.finalMessage()` to get the complete `Anthropic.Message` for that turn. Your existing tool-use logic works from that whole message: it looks at `stop_reason`, handles the tool calls, and starts the next streamed turn.

The SDK's tool runner is the other route, and it streams when you set `stream: true`.